A user who ticks only some items on a scope checklist gets a draft AI usage policy containing just those sections, arranged as the checklist lists them. Every one opens with a header and scope sentence, continues with substantive rules adapted from cited model policies, credits a specific source inline wherever a rule was adapted from it, and finishes with open questions. This layout comes from policy-starter, the policy-drafting skill in the ai-governance-legal plugin of Anthropic's claude-for-legal repository.